`client.beta.sessions.create` starts a Claude Managed Agents (beta) session from Python using an agent that already exists. For file mounts and for MCP (Model Context Protocol) use alike, the typical call passes `agent`, `environment_id=environment.id` and `async_tools={"type": "enabled"}`. The `agent` value is either `agent.id` or a dictionary with `type`, `id` and `version`. Then `resources` adds mounted files, or `vault_ids` adds MCP credentials.

```python
session = client.beta.sessions.create(
    agent=agent.id,
    environment_id=environment.id,
    async_tools={"type": "enabled"},
    vault_ids=[vault.id],
)
```